A developer at a furniture retailer has just run sixty test questions through a Claude-powered returns chatbot. Her product manager wants to know how it did, and she is torn between forwarding the JSON results file and spending an afternoon writing a small HTML page to display it.

The build-eval workflow of the claude-api skill (`/claude-api build-eval`) settles this. An eval there is a set of inputs, a way to run the app on each and a way to grade each output, and its human-readable deliverable is the generated `report.html`. Raw JSON and hand-rolled HTML indexes are both ruled out. A report builder from the skill's base directory, run with `node` or `bun`, writes the page from the flow directory, the folder that holds the eval's results:

```bash
R="<base directory>/shared/evals/report"
B="$R/build-report.mjs"; [ -f "$B" ] || B="$R/build-report-lite.mjs"
node "$B" .claude/hillclimb/<flow>/
```

She sends the product manager the resulting `report.html`.